**I'm planning a Claude connector that moves files around. Is the file transfer spec stable, and can I start there before my server is connected to Claude?**

No on both counts. File transfers, where a tool receives a file from Claude (upload) or returns one to Claude (download), are meant for developers whose remote MCP server already works as a connector in Claude. Get the connector working first, then add files.

As for stability, the feature is built on an experimental MCP extension named File Uploads and Downloads, with the identifier `io.modelcontextprotocol/files`. Breaking changes to that extension are expected, so plan on revisiting your upload and download code when it changes.